**`mint-key`, `ANTHROPIC_ENVIRONMENT_KEY`, `revoke-key`**

These three names give the sequence for replacing an environment key that you created yourself in self-hosted Claude Managed Agents:

1. `cma-server-admin mint-key` creates a new key for the same environment.
2. `ANTHROPIC_ENVIRONMENT_KEY` is set to the new key on each process that polls, and each process is restarted.
3. `cma-server-admin revoke-key` revokes the old key once no worker uses it.

The order matters. A worker that is still on the old key when it is revoked receives a `401` error and gives up the session it was serving.